**Haiku models stay on the older tokenizer, right? I assumed only the bigger, newer Claude models had switched.**

That assumption doesn't hold for Claude Haiku 5.5. A tokenizer is the component that splits text into the tokens a model counts, and Claude Haiku 5.5 uses the newer one, the same tokenizer found in Claude 4.7 and later models. This is a change from Claude Haiku 4.5. In practice, identical text comes out to approximately 30 percent more tokens on Claude Haiku 5.5 than on Claude Haiku 4.5, with the exact increase depending on the content. Request and response shapes don't depend on the tokenizer, but your token measurements and token budgets do.